# How to count steps and main-loop tokens with the TypeScript Claude Agent SDK

This procedure reports the number of steps (request/response cycles), input tokens and output tokens for the main agent loop of one `query()` call.

1. Create a set for message IDs. Parallel tool use produces multiple assistant messages with the same `id` and the same usage data, and counting each copy inflates the total.
2. Accept only assistant messages that have no `parent_tool_use_id`. This check skips subagent messages.
3. Add `input_tokens` the first time an ID appears.
4. Sum `usage.output_tokens` over every result message. A call can emit several results, and the `usage` on each covers the main loop for that result's turn alone.
5. Put the loop in `try`/`catch` and print afterwards.

```typescript
import { query } from "@anthropic-ai/claude-agent-sdk";

const seenIds = new Set<string>();
let inputTokens = 0;
let outputTokens = 0;

try {
  for await (const message of query({ prompt: "Summarize this project" })) {
    if (message.type === "assistant" && !message.parent_tool_use_id) {
      const id = message.message.id;
      if (!seenIds.has(id)) {
        seenIds.add(id);
        inputTokens += message.message.usage.input_tokens;
      }
    }
    if (message.type === "result") {
      outputTokens += message.usage.output_tokens;
    }
  }
} catch (error) {
  console.error(`Session ended with an error: ${error}`);
}

console.log(`Steps: ${seenIds.size}`);
console.log(`Input tokens: ${inputTokens}`);
console.log(`Output tokens: ${outputTokens}`);
```

Because each unique ID stands for one main-loop step, `seenIds.size` is the step count.

The `catch` block is needed because a single-shot `query()` throws after it yields an error result. By then the loop has already processed that result, and the input total reflects the steps that ran before the failure. A connection or process failure is different: it yields no result message at all. On some error results `usage` also understates spend. With `error_max_budget_usd`, for example, it omits the response that crossed the budget.